`.apiKey` is the credential to use in Apple's Simulator when you build with Claude for Foundation Models, the beta Swift package that plugs Claude into the Foundation Models framework. The Simulator is unable to perform App Attest, Apple's app-integrity check, so `.appAttest` is reserved for runs on a physical device. Pass a Developer API key scoped to one workspace, and keep it out of released builds.

```swift
// In the Simulator
ClaudeLanguageModel(name: .sonnet5, auth: .apiKey("YOUR_API_KEY"))

// On a device
ClaudeLanguageModel(name: .sonnet5, auth: .appAttest(clientID: "clid_..."))
```